**One of Claude's memory files has grown huge. At what size do reads start behaving differently?**

Two thresholds apply to the memory tool's `view` command. The tool description Claude receives for `memory_20250818` says the text view is truncated for files longer than 16,000 characters, so your handler should expect follow-up `view` calls with a `view_range` to read further. The second limit counts lines: above 999,999, the recommended response is this error:

```text
File {path} exceeds maximum line limit of 999,999 lines.
```

While you're in that code, cover images as well. The same description says `view` displays `.jpg`, `.jpeg` and `.png` files, which means calls on image paths can reach your handler. The memory tool runs client-side, so your application handles all of these requests.